Claude Code's OpenTelemetry event `claude_code.permission_mode_changed` describes a permission mode switch with three attributes. `from_mode` holds the previous mode, for example `"default"`, `"plan"`, `"acceptEdits"`, `"auto"`, or `"bypassPermissions"`. `to_mode` holds the new mode. `trigger` states what caused the change, for example `"shift_tab"`, `"exit_plan_mode"`, or `"auto_gate_denied"`. Some changes carry no `trigger`, such as when the SDK sets the permission mode through `setPermissionMode()`.